Trusted apps, simple first tasks such as organizing or research, carefully specific prompts, and close monitoring early on are Anthropic's advice for anyone letting Claude operate their screen. Claude touches the desktop, browser, and apps directly, unsandboxed. Prompt injection scanning runs and Claude can be stopped at any moment, yet Claude makes mistakes and attacks keep evolving. The advice applies to computer use, which Pro, Max, and Ultra users can run in beta in Claude Cowork and Claude Code through Claude Desktop on macOS or Windows.